**What changes between a demo agent and a real one**

Moving from a toy weather script to a production system on the Claude API changes the tools and the plumbing, and leaves the control flow alone. Take a compliance agent that reviews structural reports. Its tools do real building-code lookups where the demo returned a hardcoded string. Its progress reaches the UI as server-sent events, and each risk finding is saved to a database table as the agent works. Underneath, the code still calls Claude, executes the requested tools and feeds the results back, which is the ordinary agent loop.